**Q: When a channel's on/off setting comes from a parent channel or from the workspace, what identifier do I get back?**

A: The Anthropic Terraform provider's `anthropic_beta_claude_tag_slack_channels` data source reports the origin of `enabled`, the setting for whether Claude is on, under `items.sources.enabled`. For a parent channel, `items.sources.enabled.slack_parent_channel` carries `slack_channel_id`, the parent channel's identifier, which starts with `slch_`. For the workspace, `items.sources.enabled.slack_workspace` carries `slack_workspace_id`, the workspace's identifier, which starts with `slws_`. Both are read-only strings. Neither uses Slack's own prefixes, which are `C` or `G` for a channel and `T` for a workspace.